An astronomy club's app answers questions about this month's comet sightings, and a volunteer pastes fresh news into the prompt each week. The developer wants Claude to find current results itself.

The web search tool in the Claude Messages API returns real-time results in the API response. The version matters for data handling. `web_search_20260209` and later use dynamic filtering by default. Dynamic filtering relies on code execution, so it is ineligible for all three of Anthropic's data handling arrangements: legacy zero data retention (Legacy ZDR), Enterprise Frontier Safeguards ZDR (EFS ZDR, in beta) and HIPAA readiness.

A developer whose organization has one of these arrangements keeps web search eligible by adding this field to the tool definition, which turns dynamic filtering off:

```json
"allowed_callers": ["direct"]
```

The API should not be counted on to block a request that omits the field.